A systems analyst scheduled a job for 00:15 UTC to fetch yesterday's Claude cost across the organizations of a Claude for Government tenant. It fails each night with a 400 error, yet works when she reruns it at her desk.

Her job calls the Analytics API with a tenant usage key (beta), and these keys read whole days only. Yesterday becomes readable at 01:00 UTC today; before then, a range covering it returns a 400 error. Scheduling the job after 01:00 UTC fixes the failure.

The other day rules also apply. `starting_at`, and `ending_at` if she sends it, must be midnight UTC:

```
starting_at=2026-10-01T00:00:00Z&ending_at=2026-11-01T00:00:00Z
```

She leaves out `time_bucket_width` or sets it to `1d`. If a range includes today (UTC), today is left out.